A Legacy ZDR arrangement is a prerequisite for a Claude Platform vendor whose customers ("end customers") apply to Anthropic directly for zero data retention (ZDR) on Covered Models. The organization that serves end customers is the one that needs it, and a vendor without one asks its account team. The vendor also needs an admin who can accept the Platform Zero Data Retention terms in the Verification Portal.